**Registering versus permitting: Claude Code's three marketplace settings compared**

Claude Code settings accept marketplace source objects under three keys, which differ in shape and in the values they allow.

`extraKnownMarketplaces` registers plugin marketplaces. It is a map keyed by marketplace name, and each value is an object with `source`. This entry tracks the `main` branch of a git repository:

```json
{
  "extraKnownMarketplaces": {
    "your-marketplace": {
      "source": {
        "source": "git",
        "url": "https://git.example.com/your-org/your-marketplace.git",
        "ref": "main"
      }
    }
  }
}
```

`strictKnownMarketplaces` (the allowlist) and `blockedMarketplaces` (the blocklist) are policy lists, written as arrays of source objects. The following allows a GitHub owner and an internal host:

```json
{
  "strictKnownMarketplaces": [
    { "source": "github", "repo": "your-org/*" },
    { "source": "hostPattern", "hostPattern": "^git\\.example\\.com$" }
  ]
}
```

Neither object in that array would work for registration. `hostPattern`, `pathPattern`, `skills-dir`, and `owner/*` are valid in the two policy lists only. `hostPattern` and `pathPattern` are regular expressions, applied to a source before Claude Code fetches from it. The `owner/*` form needs v2.1.223 or later. Outside the policy lists, a `github` source's `repo` identifies one repository: `extraKnownMarketplaces` treats `owner/*` as literal text so the clone fails, and `claude plugin marketplace add` turns it down as not a valid `owner/repo` shorthand.

The allowlist shown also has a side effect. It contains no `{"source": "skills-dir"}` entry, so skills-directory plugins stop loading. Those plugins also stop loading, entry or no entry, when `strictPluginOnlyCustomization` locks any customization type.